Half of a fleet-maintenance platform runs on Google Cloud, and the other half, gained in an acquisition, identifies its services through Microsoft Entra ID. Both halves call the Claude API with one long-lived key that has been copied into several config stores. The platform engineer would like each service to prove who it is with the identity that it already has.

Workload Identity Federation, launched on May 4, 2026, fits this. It let workloads authenticate to the Claude API with short-lived OIDC tokens instead of long-lived static API keys. The tokens came from the developer's own identity provider. The providers named at launch were AWS IAM, Google Cloud, GitHub Actions, Kubernetes, Microsoft Entra ID, Okta, SPIFFE, and more, which covers both halves.

The engineer configures issuers and federation rules in the Claude Console, and the SDK exchanges and refreshes the tokens automatically.